# Worked example: an Enterprise owner keeps one-time sign-in codes off

Priya is an owner of an organization on a Claude Enterprise plan. She is reviewing **One-time sign-in codes**, the setting that lets users have Claude find a one-time code in a connected app, such as email, and offer it for their approval. The feature isn't available in every organization, but it is in hers. She notes that any code Claude finds remains in the chat and in any compliance logs, and she decides that colleagues should keep entering codes by hand for now.

In **Organization settings > Capabilities**, the setting shows as off, which is the Enterprise default. Team plans differ: there it is on by default. The off state she sees is temporary. On January 19, 2027, the setting turns on by default for Enterprise plans where it's available, unless an owner has chosen to keep it off.

To record that choice, Priya goes to **One-time sign-in codes** before January 18 and clicks **Keep disabled**. The click is needed even though the setting already reads off.

She then tells her colleagues what to expect. The setting applies to everyone in the organization, and it covers passcodes too. With it off, people can still type a sign-in code themselves, but Claude can't find a passcode for them to approve. Should she turn it on later from the same page, a desktop app that is already running may take up to an hour to receive the change.